**File frames with full content are too big for our server. Does label-based filtering in Inference hooks still work if we skip the bytes?**

It does. With file checks (beta) in Inference hooks for Claude Enterprise, Anthropic reads Microsoft Purview Information Protection (MIP) sensitivity labels from the file's own bytes and reports the result in the file frame, the message your AI security server gets for a covered upload. That read happens whether **Send file content** is on or off. Off is the default, and then the file frame has none of the file's bytes or text, so your server can decide from labels alone. This applies to file frames only. While **Check prompts and tool calls** is on, prompt frames also arrive, and one can hold text extracted from a file you allowed.